The agent-creator agent handles the first draft of each agent in Phase 5 of `/plugin-dev:create-plugin`, the plugin-dev workflow for building Claude Code plugins. Claude supplies a description of what the new agent should do, and agent-creator generates three things: an identifier, a whenToUse with examples, and a systemPrompt. Claude is then to create the agent's markdown file with frontmatter and the system prompt, add an appropriate model, color and tools, and validate the result with the `validate-agent.sh` script.